**Adding `offline_access` after the fact**

*Months into integrating Claude's Linked billing, we realized early customers approved without `offline_access`. I figure we must unlink each one and start over?*

No unlink is involved. Have each of those customers approve again. The new approval replaces their connection, the record tying their Claude organization to one of your user profiles, and it gets you a refresh token.

Two conditions must both hold for a refresh token to be issued. Your app needs **Offline access** turned on, and the customer must approve `billing:attribution offline_access`. The refresh token is what you exchange for new access tokens, which last at most 1 hour. Linked billing belongs to Claude Platform OAuth, a Beta Service whose behavior can change.